**Half my day goes to hunting for a decision that might be in an email, a chat thread or some wiki page. Does Anthropic have a plugin that searches all of them at once?**

That's what the enterprise-search plugin in Anthropic's anthropics/knowledge-work-plugins repository is for. It is described as finding anything across email, chat, docs and wikis, with one query across all your company's tools. It reaches those tools through connectors, which link Claude to external systems via MCP servers. The enterprise-search plugin lists connectors for Slack, Notion, Guru, Jira, Asana and Microsoft 365.